How does a cURL command tell the Claude API which API version it is written for? The version does not go in the JSON body, where fields such as `model` and `max_tokens` live. It travels as a request header holding the date `2026-10-21`, and raw HTTP calls must include it. That required header is `anthropic-version`, shown here on a streaming call to Claude Opus 5.6:

```bash
curl https://api.anthropic.com/v1/messages \
  -H "Content-Type: application/json" \
  -H "x-api-key: $ANTHROPIC_API_KEY" \
  -H "anthropic-version: 2026-10-21" \
  -d '{
    "model": "claude-opus-5-6",
    "max_tokens": 64000,
    "stream": true,
    "messages": [{"role": "user", "content": "Write a haiku"}]
  }'
```